# How to stop scheduled runs that the Claude Enterprise IP allowlist leaves going

The IP allowlist (beta) of a Claude Enterprise organization blocks users outside trusted IP ranges from covered apps. Blocking a user doesn't halt everything that user already set in motion, so some work needs separate action.

## Step 1: Identify the kind of work

**A task in a chat.** When the block lands while Claude is working on a task in a chat, that task can continue for up to 24 hours. The user can't open or control the chat from outside the list.

**A cloud scheduled task.** These tasks start runs on a schedule or on GitHub events. They keep doing so for a blocked user, and no time limit applies. The behavior holds for scheduled tasks in Cowork, scheduled tasks in the unified Claude experience, and Claude Code cloud scheduled tasks. From outside the list, the user can't open or change them in the Claude apps.

## Step 2: Stop new scheduled runs for one user

Choose either action:

1. Remove the user from the organization.
2. Take away any custom roles that grant the user the scheduled tasks permission.

## Step 3: Stop new scheduled runs for every member, if needed

An owner performs this step in claude.ai:

1. Go to **Organization settings**.
2. Open the Capabilities settings page (`https://claude.ai/admin-settings/capabilities`).
3. Find the **Remote sessions** section.
4. Turn off **Scheduled tasks**.

One exception remains after Step 3: scheduled tasks that belong to Claude in Slack can keep running.